`JoinParam4WithoutLogin` is the struct that carries meeting details in the join pattern that the Zoom plugin recommends for the Windows Meeting SDK. It holds `meetingNumber`, `userName`, `psw` (left empty if there is no password), `isVideoOff` and `isAudioOff`, with `vanityID`, `customer_key` and `webinarToken` set to `nullptr`. The struct is assigned to `joinParam.param.withoutloginuserJoin`, and `userType` must be `SDK_UT_WITHOUT_LOGIN` for JWT auth.

```cpp
JoinParam joinParam;
joinParam.userType = SDK_UT_WITHOUT_LOGIN;  // REQUIRED for JWT auth

JoinParam4WithoutLogin withoutLoginParam;
withoutLoginParam.meetingNumber = 1234567890;  // Your meeting number
withoutLoginParam.userName = L"Bot User";
withoutLoginParam.psw = L"meeting_password";  // Empty if no password
withoutLoginParam.vanityID = nullptr;
withoutLoginParam.customer_key = nullptr;
withoutLoginParam.webinarToken = nullptr;
withoutLoginParam.isVideoOff = false;
withoutLoginParam.isAudioOff = false;

joinParam.param.withoutloginuserJoin = withoutLoginParam;
meetingService->Join(joinParam);
```